Detaching your Google Cloud Storage bucket from a workspace with the `ant` CLI is a workspace request that sets `inference_data_privacy`, and so is attaching it. For such requests to the Claude Platform Admin API, `ant` omits the beta header of Enterprise Frontier Safeguards, the beta that includes customer-owned storage, even though it adds that header to External Storage requests (those on Anthropic's record of the bucket). You provide the value `efs-2026-10-01` on the command line, through the `--beta` flag:

```bash
--beta efs-2026-10-01
```